Preparing for a client renewal, an account executive named Jules asks Claude, "Tell me everything about Northfield and what went wrong and what we promised." The reply covers a few emails and skips the discussion he remembers best.

When results from Claude's Microsoft 365 connector are partial or miss what was expected, four adjustments to the request can help: be more specific about the need, specify locations and date ranges, use exact phrases from the content, and break a complex request into simpler questions.

Jules applies all four. He first asks, "Search my Outlook email from March through May for the phrase 'extended support window'." Then he sends a separate question: "What did we discuss in Teams about the Northfield delivery delay in April?" The Teams question needs a work or school account, which he has.